The Kajabi connector gives Claude a group of site and content tools. For blogs it has `create_blog` and `create_blog_post`, and for pages `create_landing_page`. Navigation bars are covered by `create_navbar` and `create_navbar_link`. The group is completed by `create_form`, `create_post`, `create_announcement` and `add_media`.